The sample report in the Claude Cookbook "Tool evaluation" recipe (September 2025), whose agent loop is configured with `claude-sonnet-4-6`, includes two correct tasks with different costs. In the photon energy task, the example calculator tool accepted the agent's first expression, and the task finished with 1 call in 8.61 seconds. In the quadratic equation task, the agent ran into syntax errors with `sqrt` and `^` before finding expressions that worked, and the task took 4 calls and 16.37 seconds.